**Does the Claude API raise an error if there isn't enough output room for a compaction summary? I was going to rely on exception handling in Java.**

It doesn't, so exception handling won't catch this. In threshold compaction (beta, `compact_20260112` edit with the `compact-2026-01-12` header), the request's output limit also caps the summary. When the limit is too low, the summary can be cut off or missing, and the API returns no error.

The limit is `max_tokens` in the API, `maxTokens` in Java and PHP, and `MaxTokens` in C# and Go. Set it high enough up front. On Claude Opus 5.6, which writes long summaries, use at least 16,000, and at the `xhigh` or `max` effort level use at least 64,000 and stream the response.